"Custom" is a role that can be selected for a member on Claude Enterprise plans. A member set to Custom has their access controlled through group memberships and custom roles. To see what that produces for a particular person, open the "⋮" menu on the right side of their row and select "View effective role," which shows exactly what the custom role member can access.